**Q: Where's the ID for a failed Claude API call? I looked inside the `error` object and found only two fields.**

It sits one level up, in the top-level `request_id`. Here is a 400 error body:

```json
{
  "type": "error",
  "error": {
    "type": "invalid_request_error",
    "message": "max_tokens: Field required"
  },
  "request_id": "req_011CSHoEeqs5C35K2UUqR7Fy"
}
```

The two fields you found are `error.type`, which names the specific kind of error (`invalid_request_error` here), and `error.message`, which explains it (`max_tokens: Field required`). Note that `type` appears twice. The outer one is `"error"`, while the nested one tells errors apart. To log a failure usefully, read `error.type`, `error.message` and `request_id`.